**Q:** I administer Claude Desktop on third-party (3P). Users keep pre-approving all of Claude's design and deck saves for a whole task. Can I take that option away?

**A:** Yes. The option is **Allow for this task**, offered in Claude Desktop 20.3155.0 or later when Claude asks to create a design or deck, save one, or upload a file to one in a task. To remove it, set `mcpPersistentAlwaysAllowEnabled` to `false`:

```json
{
  "mcpPersistentAlwaysAllowEnabled": false
}
```

The key also affects Code sessions. With it set to `false`, Claude Desktop offers **Allow for this session** in Code instead of **Always allow**.